A close that takes less time, shadow calculations run in every period, and figures that auditors can each trace back to their origin are the results Anthropic attaches to using Claude in a fund's back office. Shadow calculations are those the team runs itself and compares with the administrator's. Anthropic names these results as the outcome for fund finance and treasury in its guide "The AI investment firm".